# Design note: four controls over a Claude response

The Claude API separates response behavior into distinct parameters, each of which the beta `POST /v1/messages/count_tokens` endpoint accepts alongside `messages` and `model`.

**Effort.** `output_config.effort` has five levels: `low`, `medium`, `high`, `xhigh` and `max`. Raising it trades time for the possibility of more thorough analysis.

**Format.** Structured outputs use `output_config.format`, an object whose `type` is `"json_schema"` and whose `schema` contains the JSON schema for Claude's output. A third field of the same object, `output_config.task_budget`, configures token budget tracking across contexts.

**Thinking.** The `thinking` parameter offers two modes. Under `{"type": "adaptive"}`, Claude decides when to think and how much. Under `{"type": "enabled"}`, called manual extended thinking, the developer supplies `budget_tokens` of at least 1,024. Tokens spent thinking count toward `max_tokens`. The model determines which `type` values work and what omitting the parameter does.

**Speed.** `speed` selects the inference speed mode, `"standard"` or `"fast"`. Fast means high output-tokens-per-second inference, and on some models it requires the `fast-mode-2026-02-01` beta header.

The body below combines these settings. `MODEL_ID` is a placeholder for a model that accepts adaptive thinking.

```json
{
  "model": "MODEL_ID",
  "messages": [{"role": "user", "content": "Name the Greek word for Sun."}],
  "thinking": {"type": "adaptive"},
  "speed": "standard",
  "output_config": {
    "effort": "medium",
    "format": {
      "type": "json_schema",
      "schema": {
        "type": "object",
        "properties": {"answer": {"type": "string"}},
        "required": ["answer"]
      }
    }
  }
}
```